**The binary-endpoint prompt**

"Sample Size Calculation - Binary Endpoint" is the prompt used in Step 4 of the clinical-trial-protocol skill, part of Anthropic's life-sciences repository, when the primary endpoint is a proportion, success rate or response rate. Claude asks for the expected proportion in the control group and the expected proportion in the treatment group. Each is entered as a number from 0 to 1, for example 0.60 for 60% or 0.75 for 75%. A third question asks the user to pick superiority or non-inferiority as the study design.